**The value of `aws:SourceAccount` for EFS storage on Bedrock**

`aws:SourceAccount` takes the platform's AWS account ID in both the S3 bucket policy and the KMS key policy used for Enterprise Frontier Safeguards (EFS) on Amazon Bedrock. The platform is the company that serves Claude to end customers through Bedrock. The end customer's account ID does not go there. This holds in both arrangements, whether the platform or the end customer holds the bucket and key.